Two services share one Claude Platform workspace, each with its own API key, and the first uploads an Agent Skill. The second service can now read that Skill, run it, or delete it, because an upload carries no restriction to a user, a conversation or a session. Preventing this takes a separate workspace for the Skills that must stay apart, accessed solely with keys scoped to it. This behavior is the workspace-wide access that applies to every custom Skill in the Claude API.